**What can happen to an MCP extension after six quiet months?**

Six months with neither a merged change nor any activity in the Working Group or Interest Group allows the Core Maintainers to archive an extension, if it is Experimental or Beta. This is a MAY, so archiving is permitted and not automatic. An Extension Maintainer can also end an extension at those two stages by withdrawing it, which sends it to `specification/archived/`. The Model Context Protocol's SEP-3392 (Extension Lifecycle, created 2026-09-25) groups both cases under withdrawal or inactivity.